**A document held by an MCP server, plus an instruction, in one user turn (Python)**

One user message to Claude can carry both a document and a request about it, as separate entries of its `content` array. When the document is a resource on a Model Context Protocol (MCP) server, the application's own MCP client reads it by URI, and the result then needs converting into a content block. In Anthropic's Python SDK that converter is `mcp_resource_to_content`. It fails with `UnsupportedMCPValueError` on values the Claude API doesn't support.

```python
from anthropic.lib.tools.mcp import mcp_resource_to_content

resource = await mcp_client.read_resource(uri="file:///path/to/doc.txt")
content = [
    mcp_resource_to_content(resource),
    {"type": "text", "text": "Summarize this document"},
]
response = await client.beta.messages.create(
    model="claude-opus-5-6",
    max_tokens=1024,
    messages=[{"role": "user", "content": content}],
)
```